**Q: I'd like to try the finance examples in the Claude Skills Cookbook, but I guess I'll have to bring my own data files?**

You won't have to. Anthropic's Claude Skills Cookbook, in the anthropics/claude-cookbooks repository, includes four sample financial datasets in its `sample_data/` folder, two in CSV and two in JSON. `financial_statements.csv` holds quarterly P&L, balance sheet and cash flow data. `portfolio_holdings.json` is an investment portfolio with performance metrics. `budget_template.csv` contains a department budget with variance analysis. `quarterly_metrics.json` has KPIs and operational metrics. The cookbook describes these as realistic financial datasets, and they arrive with the repository when you clone it.